# Troubleshooting network access in Claude Cowork (Team and Enterprise plans)

## A newly allowlisted domain is still unreachable

**Symptom:** An owner adds a domain to the allowlist, or switches the network access mode, while a member is partway through a Cowork conversation. The conversation behaves as it did before.

**Cause:** Network settings are applied when a new Cowork session is created. Changes made during an active conversation don't take effect in that session.

**Fix:** Have the member start a new conversation, which picks up the updated settings.

## Claude reaches web content that the network settings don't allow

**Symptom:** Outbound access is restricted under **Code execution** in **Organization settings > Capabilities**, yet Claude still brings web content into a Cowork task.

**Cause:** Cowork does respect the organization's network egress permissions, the rules configured there for outbound access. Their scope has exceptions, though. They don't apply to the web fetch tool, the web search tool, or MCPs (Model Context Protocol connections), and Claude in Chrome is among the exempt MCPs. Web fetch runs server-side and has its own boundary: it is limited to search results and URLs that the user has shared.

**Fix:** Editing the allowlist won't change these tools. Team and Enterprise owners have separate controls:

- Turn off web search for Cowork and Chat in **Organization settings > Capabilities**.
- Turn off Claude in Chrome in **Organization settings > Claude in Chrome**.

**Prevention:** Review the **Code execution** network access settings before enabling Cowork for the organization.